Fewer inconsistency errors in a large Claude workflow is the outcome that a narrower prompt is meant to deliver. Limiting each prompt to just one subtask is what brings those errors down across scaled workflows. A team gets there by dividing its complex task into smaller, consistent pieces and writing a separate prompt for each piece. The name for this arrangement is prompt chaining, one of the prompting techniques for more consistent Claude output.